**Surely the mount path field has one name across all the SDKs? I'm writing an internal cheat sheet and listed only `mount_path`.**

Your cheat sheet needs three spellings. For Claude Managed Agents (beta), the optional parameter that sets where a file appears in the session sandbox is named by language:

- `mount_path` is the default form, and it is the one Python uses.
- `mountPath` applies to Java and PHP.
- `MountPath` applies to C# and Go.

The surrounding array varies as well: C# and Go call it `Resources`, while the default is `resources`. Behavior is identical whichever spelling you use, so a value of `/data.csv` puts the file at `/mnt/session/uploads/data.csv`.